**Prompt review: a Claude Code request, before and after**

A teammate drafted this prompt for Claude Code and asked for feedback:

```text
think step by step and be thorough. build the settings page. the mockup has a sidebar on the left and a form on the right
```

**Comment 1: the opening words are not a switch.** Claude Code treats `think step by step` and `be thorough` as ordinary prompt text rather than keywords. The effort level is the main control for how hard Claude thinks. Wording like this may nudge Claude within the current effort setting, but it cannot raise Claude above it.

**Comment 2: attach the mockup.** Describing a design you already have is second best. Paste the screenshot into the prompt. Files work the same way: type `@` followed by the path, and the file's contents are included in the message. Shell output can be piped in, as in `cat error.log | claude -p "what's going on here"`.

**Comment 3: "done" is undefined.** A specific prompt says where to work and what the finished result looks like, which usually avoids a round of rework. If you favor one of two sensible approaches, say which, because Claude can't infer that from the code.

**Comment 4: scope is missing.** Claude tends to build the smallest thing that satisfies a request. The phrase `be ambitious` helps because it communicates scope, which only you know, and not thinking depth.

The revised prompt, sent with the screenshot pasted in:

```text
build the settings page from the mockup. be ambitious: empty and error states, the save flow wired up, keyboard navigation, not just the layout
```